**Q: After I approve the calendar in canva-creator, Claude is supposed to repeat the Canva versus text-only row counts. Is that meant to catch mislabeled rows early?**

Yes. At Checkpoint 1 of the canva-creator skill in Anthropic's small-business plugin, Claude presents the posting calendar and asks: "Does this match the plan? Any dates to shift, channels to add, or themes to swap?" It iterates until you approve, then restates the split in the form "N rows go through Canva, M rows go through text-only drafting" before moving on. The skill's reasoning is that catching a miscategorized row at this point is free, while catching it after the designs have been generated is not.